**New to agents here. When people talk about limiting a Claude agent with "stops" and "signals", what's the difference?**

They are the two kinds of limit on an agent's longest task, and they differ in who acts on them. A stop is enforced from outside the model, either by your code or by the Claude API. A timeout in your code is a stop, and so is the API's `max_tokens` cap. A signal is a count the model can see and pace itself to, such as a clock showing elapsed seconds or a message saying the next call is the last. A stop ends the work whatever the model is doing, while a signal relies on the model adjusting its own pace.